**Holding member plugins for approval in a Claude organization**

Suppose the Owner of a Claude Team or Enterprise organization wants members to propose their plugins for the organization's library, but wants a reviewer to see each one before colleagues get it. Members should be able to submit, while other members receive nothing until an approval comes through. That arrangement results from setting **Publishing**, under **Policy** in **Organization settings**, to **Requires review**.